**The diagnostic report in Claude Desktop (Claude for Government)**

A diagnostic report is something the help desk may ask for when Claude Desktop is not working properly for a Claude for Government user. It is made inside the app from the Help menu, under Troubleshooting, and exported to a file. Review the exported file before attaching it to a ticket, so that you know what you are sharing.